A specialist's `system` prompt in Claude Managed Agents (beta) does two jobs: it narrows the agent's scope and fixes the format of its report. A test writer, for example, is barred from non-test code and reports pass/fail, relevant output and added file paths. The concurrency reviewer prompt below, a Python argument to `client.beta.agents.create`, limits the files under review and defines each finding:

```python
system="Review only the files you are pointed at. Look for concurrency bugs: unsynchronized shared state, lock ordering, non-atomic read-modify-write, retries without idempotency. Report each finding as file:line, the interleaving that triggers it, and a suggested fix; say plainly if you found none."
```